**The Salesforce REST API reference in claude-tag-plugins: base URL and headers**

The file `salesforce/skills/salesforce-api/references/api.md` belongs to the salesforce plugin in Anthropic's claude-tag-plugins repository, a collection of plugins that connect @claude to common SaaS services. It documents the Salesforce REST API and directs every request to `${SALESFORCE_INSTANCE_URL}/services/data/vXX.0/`. The version it uses in place of `vXX.0` is `v66.0`, the Spring '26 release. Requests carry these headers:

```
Authorization: Bearer ${SALESFORCE_ACCESS_TOKEN}
Content-Type: application/json          # on any request with a body
```

The `Content-Type` header applies only when the request has a body.